**A test that fails only sometimes**

An automated test for a language-exchange chat app asserts that each reply from `claude-fable-5-2` contains a reasoning section. It passes on some turns of the scripted conversation and fails on others, and the developer suspects a flaky network.

The assertion is the problem. The app uses adaptive thinking on the Claude API, in which Claude determines for each request whether to think before answering. Claude does not think on every request, and a single conversation can mix turns with thinking and turns without it. The test, and the app code that parses responses, should treat a thinking block as optional on any given turn.

Effort, the setting for how many tokens Claude spends on the whole response, affects how often thinking occurs. Claude Fable 5.2 thinks before almost every reply at `high` effort and higher, but "almost" still leaves exceptions.